# The Zoom Video SDK Command Channel on Linux

The command channel is the part of the Zoom Video SDK that carries custom data between participants in the same session. It is documented for Linux in an example in the Zoom plugin, a partner-built Claude plugin for planning, building and debugging Zoom integrations, kept in Anthropic's knowledge-work-plugins repository. That example names four uses for the channel: application-specific signaling, session transfer or waiting room coordination, real-time collaboration data, and custom control messages.

A message sent this way is called a command. The sender first obtains the channel by calling `getCmdChannel()`, then calls `sendCommand()`. The first argument chooses the audience. Passing `nullptr` broadcasts the command to all participants, and passing a user sends it to that one participant:

```cpp
IZoomVideoSDKCmdChannel* ch = sdk->getCmdChannel();
ch->sendCommand(nullptr, msg);  // broadcast
ch->sendCommand(user, msg);     // targeted
```

On the other end, the receiving application learns of the message through the `onCommandReceived(sender, command)` callback, which supplies both the sending user and the command text.

Scope is the boundary to keep in mind. The channel is session-scoped, so a broadcast reaches the participants of the sender's own session and goes no further. Commands do not span different sessions.

The string type depends on the platform. On Linux a command is a UTF-8 `const char*`, which is why the plugin's code passes a `std::string` with `command.c_str()`. Windows uses `const wchar_t*` wide strings instead.